Several teams at an insurance software company call different Claude models, and the platform lead, Amara, has been polling them in chat to learn which one carries the most traffic. The answers never add up.

Anthropic's Admin API can split the numbers for her. The Messages Usage API (`usage_report/messages`, under `https://api.anthropic.com/v1/organizations`) returns token-level usage with flexible grouping. To break tokens down by model, she adds `"group_by[]": ["model"]` to the query parameters of a GET request made with an Admin API key (`sk-ant-admin...`). In Python, with `start_time` and `end_time` as UTC datetimes:

```python
params = {
    "starting_at": start_time.strftime("%Y-%m-%dT%H:%M:%SZ"),
    "ending_at": end_time.strftime("%Y-%m-%dT%H:%M:%SZ"),
    "group_by[]": ["model"],
    "bucket_width": "1d",
}
```

The response's `data` list holds time buckets, each with `results`. Amara reads the model name from each result's `model` field, as in `result.get("model", "Unknown")`, and accumulates tokens under that name.